**What comes back after denying a spend limit increase request**

After a successful denial through the Claude API, the response body is the request record. It identifies the request (`id`, plus `type` set to `"spend_limit_increase_request"`), tells who submitted it and when (`actor`, `created_at`), and gives its `period` and `status`. The outcome appears in `resolution`, `resolved_at` and `resolved_by`, while `spend_summary` reports the member's effective limit and spend. Together these fields form the `SpendLimitIncreaseRequest` object returned by Deny Spend Limit Increase Request.